# FAQ: looking up resources from a terminal with `ant`

**What can I reach from the shell?**
Every Claude API resource. The Anthropic CLI, invoked as `ant`, gives each resource its own subcommand.

**Which resources is it best for?**
The CLI suits the control plane, meaning the resources you set up rather than the ones that come and go with each task: agents, environments, skills, vaults and files. Agents and environments change rarely, so you define, configure and debug them once per deploy or whenever a question comes up. Expect to use `ant apply`, `list`, `retrieve`, `archive` and the `--debug` flag most often.

**A list command returned far more items than the number I gave `--limit`. Is that a bug?**
No. List endpoints in `ant` auto-paginate: the CLI fetches further pages by itself. The `--limit` flag only tells the server how large each page should be, and it places no ceiling on the overall result count.

**How do I stop after a fixed number of results?**
Pass `--max-items N`, which caps the total across all pages. This command returns at most five results:

```sh
ant models list --max-items 5
```

**I only want one field from the response. Do I need to pipe into `jq`?**
You can skip `jq`. The `--transform` flag takes a GJSON path, an expression that points at fields in JSON, and `ant` extracts the matching fields itself.

**Can the two be confused?**
They control separate things. `--max-items` decides how many results come back in total, and `--transform` decides which fields are pulled out of the response.